Every file resource in Claude Managed Agents (beta), meaning an uploaded file made available to a session, needs a `file_id`. Where does that value come from in Ruby? It is the `id` of the object returned after the local file has been uploaded. Require `pathname`, wrap the path in `Pathname(...)`, and pass the result as `file:` to `client.beta.files.upload`.

```ruby
require "pathname"

upload = client.beta.files.upload(file: Pathname("data.csv"))

client.beta.sessions.resources.add(
  session.id,
  type: "file",
  file_id: upload.id
)
```